A communications officer at a state parks agency needs a trail-safety poster by Friday and a short presentation for the rangers' meeting. She has been copying Claude's suggested wording into separate layout and presentation programs, then arranging everything by hand.

Design and Slides, a feature of Claude Desktop in Claude for Government, fits both jobs. She asks Claude for a design, which can be a poster, a mockup, or a web page, for example, or she asks for a slide deck. The result opens beside her conversation, and both she and Claude can edit it. She can ask Claude to shorten the headline and then adjust the poster herself with a mouse or another pointing device.

Design and Slides are in beta. They stay off until her administrators turn them on, and they require Claude Desktop 6.6395.0 or later.